**Q: If I close the Claude support chat, do I lose my place? And should I answer in the chat or by email?**

Close it whenever you like, and answer in either place. In Claude support, chat and email are the same conversation. Each reply from Anthropic shows up in the support messenger and is also emailed to you, so closing the window won't cause you to miss one. Replying to the email continues the conversation, with no need to return to the chat.

Check the right inbox, though. The email goes to the address on the Claude account you were signed in with when you started the conversation.